`client.user_profiles.update()` in the Anthropic Python SDK changes a Claude Platform user profile, touching only the fields you pass. The first argument is the profile's `uprof_` ID, held here in `profile_id`. This call marks the account as suspended and deletes the `trial_cohort` metadata key by giving it an empty string:

```python
client = anthropic.Anthropic()

profile = client.user_profiles.update(
    profile_id,
    external_user_details={"account_status": "suspended"},
    metadata={"trial_cohort": ""},
)

print(profile)
```